**Controlling request cost and memory from admin-provisioned skills**

Every request that the Claude add-ins for Excel, PowerPoint, Word and Outlook send to the model carries the names and descriptions of all kept skills, which makes wordy skill summaries a recurring cost in size and money. Memory is a second concern, because each loaded skill stays in memory in the add-in. Admins running Claude for M365 on third-party platforms address both in their bootstrap endpoint's `skills` array by keeping skill files small and writing a brief `description` for each entry.